**My Claude agent works through steps that each depend on the previous one. I assumed adding cheaper subagents always saves money. Shouldn't I add them?**

Probably not. In the orchestrator strategy, a frontier model delegates bulk work to cheaper subagents, and that suits pieces that are independent of each other. Anthropic tested the opposite shapes on earlier models: work forming one dependent chain, and work fitting in a single context without a long cost tail. In every such case measured, on the harder BrowseComp set and on DeepWideSearch, the orchestrator's own model running alone at lower effort came out ahead of delegation. Independent external research reports the same pattern.

For a sequential agent like yours, keep one model and try lowering its effort level first.